Changing a single calendar setting of the authenticated Zoom user is a PATCH on that setting's path, and the operation is named `Patchsetting`:

```
PATCH /calendars/users/{userIdentifier}/settings/{settingId}
```

Reading the same setting uses GET on the identical path (`Getsetting`). To see every calendar setting of the authenticated user at once, an app sends GET to `/calendars/users/{userIdentifier}/settings`, which is `Listsettings`. The Zoom plugin's Calendar reference in anthropics/knowledge-work-plugins lists the three under the Zoom Calendar API's settings tag.